**Someone told me Claude Managed Agents is SDK-only and I'd have to install a client library on our build box. True?**

No. Claude Managed Agents (beta) accepts raw HTTP requests, so cURL is enough. Authentication goes in the `x-api-key` header, whose value is your API key, usually exported beforehand as the environment variable `ANTHROPIC_API_KEY`. Request bodies are JSON and are labeled with `Content-Type: application/json`. Add the version and beta headers and the setup is complete:

```bash
export ANTHROPIC_API_KEY="your-api-key"

HEADERS=(
  -H "Content-Type: application/json"
  -H "x-api-key: $ANTHROPIC_API_KEY"
  -H "anthropic-version: 2026-10-21"
  -H "anthropic-beta: managed-agents-2026-04-01"
)
```

Each cURL call to `https://api.anthropic.com`, such as `POST /v1/agents` or `POST /v1/sessions`, then includes `"${HEADERS[@]}"` to send all four.